A sandbox that reaches far more of the internet than its author intended may belong to an environment whose creation request said nothing about network access. In Claude Managed Agents (beta), the API fills that gap for a cloud environment with `unrestricted` outbound access. Someone used to the Claude Console could expect the opposite, since the Console's environment form begins on **Limited** with no additional access allowed. The fix for API callers is to include the `networking` field explicitly each time they create an environment.